"Keep it cheap," the owner of a neighborhood bookshop told the freelancer building an agent that passes newsletter drafts to one proofreading helper. The freelancer simply left background fan-out jobs out of the configuration and assumed they were off.

They were on. In Claude Managed Agents (beta), dynamic workflows let an agent start background runs of many agents, each of which uses tokens, and they are enabled by default on the `multiagent_20261001` type. Turning them off takes an explicit setting. With the Python SDK:

```python
agent = client.beta.agents.create(
    name="Newsletter lead",
    model="claude-opus-5-6",
    system="You write the newsletter. Delegate proofreading to the proofreader.",
    multiagent={
        "type": "multiagent_20261001",
        "subagents": {"type": "enabled", "predefined_agents": [proofreader.id],
                      "inline_agents": {"type": "disabled"}},
        "workflows": {"type": "disabled"},
    },
)
```

Should the shop later face a job with many pieces, `workflows: {"type": "enabled"}`, a `system` prompt line saying when to start a run, and a session budget bring workflows back.